When setting up LLM gateway single sign-on for Claude Desktop on third-party (3P), the `issuer` setting takes only the issuer base URL, such as `https://YOUR_ORG.okta.com` for Okta or the matching address for another provider. Pasting the metadata URI leaves `/.well-known/openid-configuration` on the end and doubles the path. That mistake is the most frequent cause of `OIDC discovery failed (HTTP 404)` or `OIDC discovery failed (HTTP 405)`, and deleting the suffix corrects it.